`claude_code.pull_request.count` is a Claude Code telemetry metric that measures pull requests (PRs) created during Claude sessions. The Claude Code ROI guide in the anthropics/claude-code-monitoring-guide repository gives it a high reliability rating, calling it a strong indicator of feature completion and development velocity. In pseudocode, the guide totals it per developer like this:

```
developerId = user.account_uuid
prCount = sum(claude_code.pull_request.count) by (developerId)
```